**Q: My agent loop grabs the first `tool_use` block, runs it and replies. Good enough for Claude's computer toolset?**

No, that loop would miss calls. With the computer toolset (`computer_toolset_20260801`), Claude often issues several calls in a single turn, such as a `left_click` followed by `type`. Iterate over all the `tool_use` blocks and return one `tool_result` per call, all in the next `user` message. One combined result for the whole turn is not the right shape. Every one of those results has to echo the toolset name:

```json
"toolset_name": "computer"
```

The contents can be light: only `screenshot` and `zoom` need an image, and `OK` suffices for the other member tools.